Aisha keeps a YAML file in her Ruby app that lists Claude models, with hand-written notes on where each one stands in its life and whether it can search the web or run code. The file goes stale whenever she forgets to edit it.

Much of that information can come from the models endpoint instead. Version 1.77.0 of the Anthropic Ruby SDK, released on 2026-10-07, added lifecycle stage fields and a lifecycle stage filter to `/v1/models`. The same release added a `line` field to model objects, and it added web search and code execution support to model capabilities.

On 1.77.0 or later, Aisha can list models from `/v1/models`, narrow the list with the lifecycle stage filter, read each model's `line`, and check its capabilities for web search and code execution before offering those tools in her app.